Opening new hosts to Claude and removing the blocks that other people set up are both possible with one permission in the Claude Tag API, which is in beta and offered to Claude Enterprise organizations only. Any block entry in a Bundle that isn't read-only can be deleted this way, regardless of who created it. Because these actions widen Claude's network access, limit who holds an Enterprise Admin API key carrying that permission, the `write:claude_tag` scope.